**I always read the frontmatter before running a plugin skill. Which tools does `/discord:configure` declare, and what arguments does it take?**

The `/discord:configure` skill, part of the Discord plugin for Claude Code in Anthropic's claude-plugins-official repository, lists four allowed tools:

```yaml
allowed-tools:
  - Read
  - Write
  - Bash(ls *)
  - Bash(mkdir *)
```

What it does depends on the argument you pass. With no arguments, it reports the current status and gives guidance. With a token, written as `/discord:configure <token>`, it saves that Discord bot token. With the word `clear`, as in `/discord:configure clear`, it removes the saved token.